**Q: I've built a few WebSocket apps and I'm tracing traffic in the email agent demo (anthropics/claude-agent-sdk-demos). Which message goes upstream when a UI component wants to run an action?**

Look for the type `component_action`. In the demo's UI State and Components System, this is the client-to-server WebSocket message that triggers an action from a component:

```typescript
{
  type: 'component_action',
  instanceId: string,
  actionId: string,
  params: Record<string, any>
}
```

The message has three fields besides `type`. `instanceId` is the string ID of the component instance, `actionId` is the string ID of the action to trigger, and `params` is an object holding that action's parameters. An action here is a backend TypeScript handler in `agent/custom_scripts/actions/` that can update UI state.